**Beginner here: my weather bot should offer forecasts only once a trip is picked. What do both steps look like?**

With the Claude API's mid-conversation tool changes (beta), for example on Claude Haiku 5.5, step one is declaring the tool from the first request, flagged as deferred so that it starts hidden. In Python:

```python
tools = [
    {"name": "get_forecast", "description": "Get 5-day forecast",
     "input_schema": {"type": "object", "properties": {"city": {"type": "string"}}},
     "defer_loading": True},
]
```

Step two happens when the trip is chosen. Leave `tools` untouched and append a system message to `messages` that surfaces the tool by name:

```python
{"role": "system", "content": [
    {"type": "tool_addition", "tool": {"type": "tool_reference", "name": "get_forecast"}},
]}
```

Either beta header handles this by-reference flow: `inline-tools-2026-09-15` or `mid-conversation-tool-changes-2026-07-01`. On Bedrock Mantle and Vertex, use the second. Claude Sonnet 5 doesn't support the feature.